**Q: So I approve a playbook change in the commercial-legal plugin, great, but where does it actually end up? I'd like to open the file and see it myself.**

Approved changes go into the team's practice profile. For the Commercial Counsel plugin (`commercial-legal`) in Anthropic's anthropics/claude-for-legal repository, the `review-proposals` skill applies them to this file:

```
~/.claude/plugins/config/claude-for-legal/commercial-legal/CLAUDE.md
```

The plugin is built around that profile, which is first written by a cold-start interview about how the team works. When the playbook-monitor agent later proposes playbook updates, `review-proposals` steps through them with the attorney and writes the approved ones to this `CLAUDE.md`.